# Design note: breaking down Claude Code failures and refusals by origin

**Goal.** Build one report from two Claude Code OpenTelemetry events: `claude_code.api_error`, logged when an API request fails, and `claude_code.api_refusal`, logged when a request returns `stop_reason: "refusal"`. The dimensions below exist on both events unless noted.

**Subsystem.** Group first by `query_source`, which identifies the part of Claude Code that issued the request. It separates values such as `"repl_main_thread"` and `"compact"` from `"agent:custom"`, the value for a user-defined subagent. These are examples, so the report should accept other values.

**Extension.** Six attributes tie a request to a skill, plugin, agent or MCP server: `skill.name`, `plugin.name`, `marketplace.name`, `agent.name`, `mcp_server.name` and `mcp_tool.name`. They share their definitions and redaction behavior with Claude Code's cost counter metric.

**Fast mode.** `speed` has two values. It is `"fast"` for requests made with fast mode active and `"normal"` for the rest.

**Effort.** `effort` records the effort level applied to the request. The report needs a "not sent" bucket, because the attribute disappears when Claude Code sends no effort level. A model without effort support is one such case.

**Refusal category (refusal events only).** Coverage of `category` depends on version and configuration. Every session before v2.1.341 needs `OTEL_LOG_TOOL_DETAILS=1` to send it, and some sessions still need the variable on later versions. A blank category may therefore reflect an unset variable, so the report labels such rows "not reported" instead of treating them as uncategorized refusals.